The `subtype` field names the kind of event in a Control block (`type: "control"`) in remote session messages from Anthropic's Compliance API. `permission_request` asks for permission to call a tool, and `permission_response` answers such a request. `remote_tool_call` means the server sent the user's computer a request to make a tool call, to decline it, or to say what became of it. `remote_tool_result` means the server refused a request of that kind. One call can have several of these last two events, and none reveals whether the computer ran it.